**Will my coworkers lose their Slack message history if I call Remove Slack Channel in the Claude Tag API?**

Their messages are safe. The Remove Slack Channel endpoint doesn't delete, archive, or change the Slack channel or any message in it. What it deletes is Claude Tag's own data for the channel, including the channel's settings, sessions, and memory. You identify the channel by its `slch_` ID, such as `slch_011CZkZmRt4vNq8sHbYw2KdX`, in the delete request.

The result is the same removal that an organization owner makes in claude.ai, so the API and the web route have the same effect. On the Claude Tag side the deletion is permanent, with no undo. The Claude Tag API is a beta that only Claude Enterprise organizations can use.